# Troubleshooting: Claude for M365 acts differently in two Office apps on one computer

**Symptoms.** A setting is on in Word and off in Excel, one app asks for a login while another does not, or an app is still signed in after you signed out elsewhere.

**Common cause.** The apps are not using the same storage. Every Office app on macOS has storage of its own, and on Windows two Office apps can also be separate.

**The auto-open default differs.** **In files where you've opened Claude**, under **Auto-open Claude**, decides whether the pane is set to open automatically in files with no stored choice. It lives in local storage, so it can vary by app and never follows you to a different device or browser. It is normally on until you change it. It begins off if an administrator disabled the default with the `auto_open.default_on` feature control, or if the add-in cannot confirm the administrator's settings for the current connection, for example one you kept when the deployment named another. You can turn it on in either case, and your choice survives a later change to the administrator's default.

**A second login prompt appears.** Where Office offers storage to the add-in, the add-in keeps a second copy of the sign-in there and reads it when the browser copy is gone. A Claude account sign-in to an organization that manages the add-in from the Enterprise Admin Console gets no second copy. It exists only in local storage, so members may have to log in again in another Office app.

**One app is still signed in.** Signing out clears both sign-in copies and the connector tokens from the storage in use, and other Claude panes sharing that storage sign out with it. An app with separate storage keeps its sign-in and connector tokens until you sign out there. Tokens held by Microsoft's sign-in library are not deleted by signing out.